A developer has built a reporting workflow that passed every test on sample data. On its first run against a client's live accounts it gave a cheerful, wrong answer, and he wants to know why testing missed it.

The "Absent is not zero" file in Anthropic's Small Business plugin for Claude explains this gap. It says the missing-data defects it lists show up against real connectors (the live links to tools such as accounting or email systems), not against fixtures, the prepared sample data used in tests. The reason it gives is structural: "fixtures are complete by construction, and real data is full of holes." A sample file has every field filled in, so the case of an empty or truncated field never arises. According to the file, a hole in real data reads as good news unless the skill is told otherwise.